# Worked example: reading a BetaConnector object

The Get Connector endpoint of the Claude API's Connectors API (beta, Claude Enterprise organizations only) returns a `BetaConnector`, the record of a remote MCP server that the organization has added. This excerpt of the example 200 response uses placeholder values:

```json
{
  "id": "id",
  "created_by": {
    "email_address": "email_address",
    "name": "name",
    "type": "user_actor",
    "user_id": "user_id"
  },
  "enabled": true,
  "installation_source": "custom",
  "tool_policies": [
    { "max_permission": "allow", "tool_name": "tool_name" }
  ],
  "type": "connector"
}
```

**What kind of object is it?** The `type` of `"connector"` identifies it.

**Is it switched on?** Here `enabled` is true. The field is tied to `tool_policies`: it is false when, and only when, that array holds a `*` entry of `blocked`. The single entry above has a `tool_name` and a `max_permission` of `"allow"`, which agrees with `enabled` being true.

**Where did it come from?** The `installation_source` field reads `directory` exactly when `directory_connector` is set. The value shown above, `custom`, is another one it can hold. In the example response, `directory_connector` is an object of type `"directory_connector"` with `id`, `description`, `directory_url`, `name` and `url`.

**Who touched it?** The `created_by` object is a `"user_actor"` with `email_address`, `name` and `user_id`, and `updated_by` has the same shape in the example.

The full example response also contains `created_at`, `updated_at`, `updated_by`, `directory_connector`, `managed_auth`, `name` and `url`, which the excerpt omits.